The scope selection strategy in Model Context Protocol (MCP) authorization for HTTP-based transports, version 2026-07-28, sets a priority order that MCP clients SHOULD follow during the initial authorization handshake:

1. Use the `scope` parameter from the initial `WWW-Authenticate` header in the 401 response, if the server provided one.
2. Otherwise, use all scopes defined in `scopes_supported` in the Protected Resource Metadata document. If `scopes_supported` is undefined, omit the `scope` parameter.